**Delivery Hero's Claude agent: what did it do, and at what volume?**

It merged pull requests, and more than 100 of them a day. A pull request (PR) is a proposed code change submitted for merging into a codebase. The figure comes from the description of the Code with Claude London session "Building AI-native at enterprise scale: monday.com, Doctolib and Delivery Hero," which said Delivery Hero had built an autonomous agent that "now merges 100+ PRs a day." That number reflects the rate as of the description. The agent was Delivery Hero's bet on Claude, one of three different bets presented in the session alongside those of Doctolib and monday.com.